**When a copied project ignores its instructions or lacks links**

New tasks that don't yet follow a copied project's instructions may be waiting for you to accept them. That wait applies on Claude Desktop versions before 20.12914.0 and to projects those versions copied. Immediate use requires 20.12914.0 or later and a project that wasn't already on the computer. Missing links are expected too and have to be re-added by hand. Both behaviors belong to the automatic copy of earlier third-party sessions in Claude Desktop on third-party (3P).